Silent output truncation, failure mode 6 in the catalog of Anthropic's clinical-note-extract skill, occurs when a model asked to "list all X" returns only a subset and presents it as complete. The catalog adds that on long inputs the dominant error is omission, not hallucination. The guard is not one of the numbered worker rules but the orchestrator's completion report, defined in step 4 of the skill's `SKILL.md` in the anthropics/healthcare repository.